`slack_channel` is the target type for attaching a Bundle, a named set of access for Claude, to a Slack channel with the Claude Tag API (beta, Claude Enterprise organizations only). The `slack_channel_id` value is the channel's `slch_` ID, which is not Slack's own ID. Members of a channel can use its Bundles through Claude, so attach sensitive Bundles only to private channels. In Python:

```python
client = anthropic.Anthropic()

target = client.beta.organization.claude_tag.bundles.targets.create(
    "capp_011CZkZjLP1cWxj5EtMmdgbq",
    target={
        "type": "slack_channel",
        "slack_channel_id": "slch_011CZkZmRt4vNq8sHbYw2KdX",
    },
)

print(target.id)
```